**Q: Scope of Gainsight (CS) for Claude: one account at a time, or all my customers?**

The claim in the Claude marketplace listing covers all of them. It reads: "With unified, real-time context from Gainsight CS, your AI workflows can identify and execute actions across your entire customer book of business." The listing describes the context drawn from Gainsight CS as both unified and real-time. It also says that the workflows can carry out actions as well as identify them, and that their reach is the user's whole book of business.